During a deadline week, Mei switched off every language add-on suggestion in Claude Code. She has since moved to a team that works in Kotlin, C#, and Go, and she wants Claude Code to propose the right plugins again.

What she switched off is the **LSP plugin recommendation** dialog, which offers code intelligence plugins that connect Claude Code to language servers. It stops appearing after **Disable all LSP recommendations** is chosen, or after it has been ignored five times. The remedy is identical in both cases.

Mei opens `~/.claude.json`, which is Claude Code's own configuration file, and deletes these two keys:

```
lspRecommendationDisabled
lspRecommendationIgnoredCount
```

The dialog's usual conditions still hold afterward. A marketplace must list a plugin for the edited file's extension, the plugin's binary must be installed, and the offer comes at most once per session.